An engineering manager, Wen, tracks how many uses of a deprecated function remain. The weekly figure from her team's agent looked suspiciously low on one build server, where the agent listed only the first few files.

The tally comes from the `Grep` tool's `count` mode in the TypeScript Agent SDK. In that mode, the `numFiles` and `numMatches` fields of `GrepOutput` are totals over the full result set, even when only part of it is listed. Before Claude Code v2.1.208 this was different: a `head_limit` or `offset` that truncated the listed entries also truncated those totals.

Wen's team should check which Claude Code version that server runs. On v2.1.208 or later they can read `numFiles` and `numMatches` as full totals. Because the SDK version tracks the bundled Claude Code version, that means the SDK release with the same patch number or later.